One failed check is enough for a federation rule to turn away an identity provider's JWT in Workload Identity Federation (WIF) on Claude Platform. If a token has the right subject but the wrong audience, and the rule tests both, the token is not accepted. These checks are the matchers of the rule's `match` block, and the JWT must satisfy all that are populated. The available ones are `subject_prefix` and `audience`, both strings; `claims`, a map from strings to strings; and `condition`, a string written in CEL (Common Expression Language).